**Q: We've run Claude requests in fast mode for a while. Since adding the SDK's fallback middleware, retries after a refusal fail with 400s. Could fast mode be involved?**

Quite possibly: `speed: "fast"` is a common cause of a 400 error on a client-side fallback retry. Client-side fallback is the beta middleware on Claude Platform that resends a refused request to the models you list, and it resends your original settings along with it. That carries `speed: "fast"` to a fallback model that might not accept it.

Confirm by checking which field the error names. The general remedy for these 400s is to set the named field to another value on that model's entry in your fallback list, or to `null` to remove it. The Fallback with fast mode guide covers the fix for this particular setting.